# How to onboard a customer to Linked billing

Linked billing (beta, part of Claude Platform OAuth) lets a customer pay for the Claude API usage in your product by linking their Claude organization to your OAuth app. Work through these steps for each new customer.

1. **Confirm a direct payment relationship.** Ask whether the organization pays Anthropic itself for API usage, by prepaid credits or by invoice. You can't bill an organization that pays through a cloud marketplace (AWS, Google Cloud, or Azure), or one that holds just a Claude subscription without Claude API access of its own.

2. **Ask where the balance came from.** Certain Anthropic promotional credits can't cover these requests. The monthly API credits on Claude Max, Ultra, and Team plans fall in that group, and partner, VC, and startup program credits don't qualify either.

3. **Create the user profile and link.** The user profile is the record in your organization that stands for the customer. Someone with the Admin or Billing role in the customer's organization approves your app on Claude's approval page.

4. **Sort your traffic by who caused it.** Mark a request for the customer only when that customer or their users triggered it in your product. Keep your tests, evaluations, and other customers' work off their bill. The API can't verify the distinction, which leaves it to you. Creating your app meant accepting the Linked Billing Beta Terms.

5. **Hand over a support contact.** Anthropic provides the customer with two things: the approval page and the Linked platforms page in their Claude Console. Every other question about your app, including the Claude usage that you billed, comes to you.